**Q: Spinning up a new GCP project that will call Claude Models on Google Cloud (Google managed) with customer user profile IDs. Our other project is already linked. Does that cover the new one?**

No, links are per project. Each Google Cloud project that sends user profile IDs to Claude Models on Google Cloud (Google managed) must be linked to the organization that creates your user profiles before it sends any. After linking, let your Anthropic account team know which projects you linked.

If you offer zero data retention (ZDR) and the new project will serve end customers who aren't eligible for it, read the guidance on keeping ZDR off a Google Cloud project first. Get the order right, because you can't unlink a project yourself.